**Troubleshooting: Claude Code WebFetch requests fail on a restricted network**

**Symptom.** Requests made with the WebFetch tool in Claude Code fail on a network that blocks `api.anthropic.com`. It happens even when model traffic goes to Amazon Bedrock, Google Cloud's Agent Platform, Microsoft Foundry or Claude Platform on AWS instead of the Claude API.

**Cause.** WebFetch runs a domain safety check before it retrieves a URL. The tool sends the requested hostname to `api.anthropic.com`, where it is compared with a safety blocklist that Anthropic maintains. The full URL, the path and the page contents are not part of that request. The check runs on every model provider, so a blocked `api.anthropic.com` stops WebFetch whichever provider is in use.

**A change that has no effect.** Setting `CLAUDE_CODE_DISABLE_NONESSENTIAL_TRAFFIC` opts out of all non-essential traffic, surveys included, but it leaves the WebFetch check running. Official plugin marketplace auto-install is also outside its reach and has a separate opt-out, `CLAUDE_CODE_DISABLE_OFFICIAL_MARKETPLACE_AUTOINSTALL`.

**Fix 1: allowlist the domain.** Permit `api.anthropic.com` on the network. Claude Code re-checks a blocked or failed hostname on the next request, so an earlier failure is not held against the hostname. A hostname that passes is cached for five minutes.

**Fix 2: skip the check.** Add this to Claude Code settings:

```json
{
  "skipWebFetchPreflight": true
}
```

**Warning.** With the check disabled, WebFetch attempts to retrieve any URL without consulting the blocklist. If the domains that Claude can reach need to be limited, pair the setting with `WebFetch` permission rules.